A value of 7 in the `done` key means preflight (1), assess (2) and map (4) have left their files; each step has its own power of two, up to spec at 32768, and the values are summed. Similarly, 311 under `pyv` stands for python 3.11 (major*100 + minor), `pv` packs the plugin version as major*10000 + minor*100 + patch, and `goal` uses 0 unknown, 1 understand, 2 uplift, 3 transform, 4 reimagine. These integer encodings belong to the telemetry of the Code Modernization plugin for Claude Code.